**`data.requiredCapabilities` in error `-32021`**

`data.requiredCapabilities` names what a tool call failed to declare when a Claude connector's MCP server returns error `-32021` under the experimental `io.modelcontextprotocol/files` extension. On a call of MCP revision 2026-07-28, the error is a JSON body with HTTP status `400`. This example reports a missing `upload` and omits `jsonrpc` and `id`:

```json
{
  "error": {
    "code": -32021,
    "message": "This app can't send files to this connector, so the tool didn't run.",
    "data": {
      "requiredCapabilities": {
        "extensions": { "io.modelcontextprotocol/files": { "upload": {} } }
      }
    }
  }
}
```